To see at a glance how a batch of outside counsel (OC) status requests went, counsel can read three lines at the top of a dated report:

```markdown
# OC Status Run — [YYYY-MM-DD]

**Matters processed:** [N]
**Drafts created:** [N]
**Gmail drafts:** [created / skipped — reason]
```

The report is written after every matter has been handled and is stored at `~/.claude/plugins/config/claude-for-legal/litigation-legal/oc-status/[YYYY-MM-DD]/_summary.md`. It is the run summary of `/oc-status`, a skill in the litigation-legal plugin from Anthropic's claude-for-legal GitHub repository.